A city library's small IT team began by pasting one short policy document into each prompt for Claude. Now Ingrid, the team lead, has been asked to cover the library's whole collection of reports and records, far more text than a prompt can hold.

Prompt stuffing, meaning placing all the text in the prompt, cannot handle a collection like that, because prompt length has a hard limit. Retrieval Augmented Generation (RAG) can. It chunks the documents in advance, then searches for the chunks relevant to each question and sends only those through the Claude API. The exchange is simplicity for scalability and efficiency: Ingrid's team must invest more upfront work to implement RAG properly, and in return gains access to document collections that simple stuffing would make impossible.